**Checking whether the AWS profile is what hangs**

To learn whether an AWS credential stall comes from your profile, reproduce it without Claude Code. Keep the shell and the `AWS_PROFILE` value identical, then run `aws sts get-caller-identity`. A hang there means the profile needs repair, often because its `credential_process` command asks for interactive input. Finishing sign-in ahead of launch, with a command such as `aws sso login --profile myprofile`, is the other step to take. Both apply to the Claude Code error `AWS default-chain credential resolve timed out`.